Priya is designing a database table to log what each call from her recipe app to Claude consumes, and she needs to know which columns can be marked as never empty.

In the Claude beta Messages API, a request's usage is reported by the `BetaUsage` object, which has twelve fields: `cache_creation`, `cache_creation_input_tokens`, `cache_read_input_tokens`, `fallback_credit`, `inference_geo`, `input_tokens`, `iterations`, `output_tokens`, `output_tokens_details`, `server_tool_use`, `service_tier` and `speed`.

Two of them, `input_tokens` and `output_tokens`, are typed as plain numbers that cannot be null. The other ten are each declared as a value "or null", including the two cache counts, which are `number or null`. Priya can therefore make the columns for `input_tokens` and `output_tokens` required, and she has to let the remaining ten columns accept an empty value.